It is the third late-night page this month, and Aiko, a platform engineer, again spends the first stretch of the outage working out whether a recent release caused it and which written procedure to follow. She wants to practise building an agent for that kind of digging.

The `sre-agent/` breakout in Anthropic's Agent SDK workshop (`anthropics/agent-sdk-workshop`) targets this work. Like every breakout, it has the participant combine pre-built tools and sub-agents into an agent without writing code. Its use case is incident investigation, runbook execution and deploy correlation, and it suits people who work on observability, infrastructure or platform reliability. Aiko makes her component picks and writes the system prompt in `config.py`, leaves `run.py` untouched, and runs `./workshop breakout <name>`. The tools read from mock JSON in the breakout's `data/` folder.